**A one-line error that hides the real cause**

Gareth maintains an open-source library and wants to watch a long test run from the kitchen on his phone. The connection never starts, and all he sees is "Remote credentials fetch failed". He has already rebooted twice.

The feature he is starting is Remote Control, which lets claude.ai/code or the Claude mobile app continue a Claude Code session on his machine. To establish that connection, Claude Code needs a short-lived credential from the Anthropic API, and this message says it couldn't get one. The full error goes to a debug log, so Gareth should start a session from his shell with logging on:

```bash
claude --remote-control --debug-file claude-debug.log
```

He then searches `claude-debug.log` for `code-session` to read the full error. Common causes are a firewall or proxy blocking the request, or an earlier failure to create the session.